**Q: What do `budget` and `vault_ids` mean on a Claude Managed Agents deployment? I read the budget as one pot of dollars for the whole deployment.**

Both parts of that reading need correcting. In the Claude Managed Agents beta, `budget` is a spend ceiling stamped onto each session created from the deployment. Its amount is in cents, written as a string: "500" is $5, and "2500" is $25.00. `USD` is the only currency currently supported. The field is optional and is absent from the returned deployment when no budget is set.

`vault_ids` is an array of strings listing the vaults that supply stored credentials to sessions created from the deployment. A request to `POST /v1/deployments` accepts at most 50 vault IDs.